**Q: I have telemetry disabled in Claude Code, so its requests to the API go out uncompressed, don't they?**

A: Not the large ones, as of Claude Code 2.1.300. That release changed large requests to api.anthropic.com to use gzip compression even when telemetry is disabled, so switching telemetry off does not switch compression off. Compression has its own control, an environment variable that turns it off when set to `0`:

```bash
CLAUDE_CODE_GZIP_REQUEST_BODIES=0
```

The change as described covers large requests sent to api.anthropic.com.